Consider a Claude for Government administrator who cuts an idle limit from 30 minutes to 15 on the Config page. Anyone who signs in afterward has the 15-minute limit right away. A member whose session began under the 30-minute value moves to 15 within 30 minutes, the period that session already had. This is how a shorter **Session idle timeout** reaches new and existing sessions.